`messages`, in the `params` of a Claude API Message Batch request (beta `POST /v1/messages/batches`), holds the prior conversational turns, and the model generates the next Message. Each entry is an object with a `role` and `content`. Claude models are trained on alternating `user` and `assistant` turns, and consecutive turns of the same role are combined into a single turn. One request can carry up to 100,000 messages. The simplest value is a single `user` message:

```json
[{"role": "user", "content": "Hello, Claude"}]
```